Filling in a connector form, a developer at a brewery inventory startup must enter "page size field", "maximum page size" and "next page field" for the company's Claude Code usage feed.

The Claude Code Analytics API, part of the Admin API, answers with two optional query parameters. `limit` is an integer giving the records per page; it defaults to 20 and accepts at most 1000. `page` is a string holding an opaque cursor token, meaning a value the client copies rather than builds. It comes from the `next_page` field of the previous response.

```bash
curl "https://api.anthropic.com/v1/organizations/usage_report/claude_code?\
starting_at=2025-09-08&\
page=page_MjAyNS0wNS0xNFQwMDowMDowMFo=" \
  -H "anthropic-version: 2026-10-21" \
  -H "x-api-key: $ANTHROPIC_ADMIN_KEY"
```

The connector leaves `page` out of the first request and sends `starting_at`, the required UTC date, alongside it on later ones. A key scoped to a single workspace won't authenticate.